An IT administrator at a school district wants a script that lists the tables, compute warehouses and user accounts in the district's Snowflake account. He searches for separate web addresses for each of these and finds none.

The snowflake-api skill's reference in Anthropic's claude-tag-plugins repository says the Snowflake SQL API v2 has only three endpoints:

```
POST /api/v2/statements
GET  /api/v2/statements/{handle}
POST /api/v2/statements/{handle}/cancel
```

The first submits a statement, the second polls its status or fetches its results, and the third cancels it. `{handle}` is the `statementHandle` value returned on submission. In the reference's words, "That's the whole surface." Catalog browsing, warehouse management and user management are done in SQL instead, through `SHOW`, `DESCRIBE`, `INFORMATION_SCHEMA` and `ACCOUNT_USAGE` queries. The administrator writes those queries and submits each one via `POST /api/v2/statements`.